**Totaling connector tool calls over several days**

A Claude Enterprise analyst who fetches connector call counts one day at a time adds the daily values to get a range total, but must treat the total as null if the window reaches back past 2026-05-29. Passing `starting_date` and `ending_date` to `GET /v1/organizations/analytics/connectors` (Claude API, `read:analytics` scope) has the server do the summing and the null check. Individual days before 2026-05-29 also come back null rather than 0, as does every day for an organization without the read/write split enabled. The affected fields are `read_call_count`, `write_call_count` and `unclassified_call_count`.